Resending a truncated answer as the closing assistant message of a Claude API request, so that the model resumes mid-text, is not possible on any current Claude model. The request fails with a 400 error because it ends on an assistant turn. This technique, prefill continuation, remains available only on the legacy Claude Haiku 4.5. The models that reject it are Claude Fable 5.1, Claude Haiku 5.5, Claude Opus 5.5 and Claude Sonnet 5.5, and choosing a different one among them does not avoid the error.